**The `programs.efs` object for an approved user profile**

`programs.efs` is the object on a Claude Platform user profile that reports a customer's Enterprise Frontier Safeguards (EFS) status. It has a top-level `status` and a `features` object in which each feature holds its own `status`. For an approved user profile it looks like this:

```json
{
  "status": "active",
  "features": {
    "data_retention_exemption": { "status": "active" },
    "cmek": { "status": "active" },
    "storage": { "status": "active" },
    "human_review_exemption": { "status": "active" }
  }
}
```